**Match: rows 1 to 4 and 16 of the decision table**

Match means no action in the Compliance API's Security posture daily check. Read a `null` `state` as `in_force`. The newest stored activity is:

- `attested`, `changed`, or `renewed`: `created_at` equals `attested_at`, `state` is `in_force`, and `status` pairs.
- `cleared`, or none: `attestation` is `null`, unless `status` is `failed` with `current_value` `null`.
- `lapsed` with `completed` or `control_failed`: `attestation` is `null`.
- `lapsed` with `accepted_risk`: `attestation` is `null`, or shows the earlier activity's time with `state` `check_passing` or `setting_changed`.